**Does picking one Microsoft Foundry hosting option over the other change whose terms cover model calls from self-hosted Claude Managed Agents? I assumed all the clouds worked alike.**

The hosting option doesn't change it, and the clouds differ. Under both Foundry hosting options, Anthropic's data use terms apply to the calls, and Microsoft's terms also apply to your use of Foundry.

With Amazon Bedrock or Claude Models on Google Cloud (Google managed), your organization's agreement with that cloud provider applies, including its data retention terms. With a model gateway, the terms are those of the provider that the gateway sends the calls to.

Some models also have their own data retention requirement, and it applies wherever such a model is offered.